Before adding a meeting notetaker to Claude, Kwame, a volunteer coordinator at a community garden network, has a simple question: will the people on his calls know that the conversation is being captured, and what governs the recordings afterward?

The Claude marketplace listing for Read AI speaks to both points. It describes Read AI, an AI meeting notetaker and meeting intelligence platform, as built "consent-first", and explains that participants are notified when meetings are captured. On data handling, the listing says that enterprise-grade privacy, security and compliance controls govern how meeting data is handled, and it cites SOC 2 Type II alongside those controls. These statements are the listing's own description of the product. Going by that description, Kwame's volunteers would receive notice when a meeting is captured.